**Q: The API I'm wrapping has about 80 endpoints. I assume the MCP server should just register 80 tools, one for each?**

The `build-mcp-server` skill in Anthropic's mcp-server-dev plugin advises against that. Its guidance for wrapping 50+ endpoints is "don't register them all." It uses the search + execute pattern, which exposes only two tools. `search_actions` finds the actions that match an intent, and `execute_action` runs one action by its ID. Both are backed by a catalog in which every action has an `id`, a `description` and a `paramSchema`:

```typescript
const CATALOG = loadActionCatalog(); // { id, description, paramSchema }[]
```

With 80 endpoints, your API is past that threshold. One tool per action is the pattern that the skill's basic scaffold shows with `search_items` and `get_item`.